How much checking is enough? A call-center analytics vendor just added key alerts from Anthropic to an existing URL, and its engineer has drafted a twelve-step inspection for each of the company's four encryption keys in case an earlier problem went unreported.

The catch-up for encryption key events in organization webhooks (beta, Claude API) is shorter. Confirm that the endpoint's `state` is `enabled`, list your customer-managed encryption keys, and validate each one. If no event arrived for a key and validation returns `success`, that key needs no more checks, unless Messages API requests fail.

Both conditions matter. The shortcut covers keys with no received event, and failing Messages API requests are a reason to keep looking even after a `success`. Because Anthropic doesn't tell you about dropped or skipped events, the engineer should also schedule this list-and-validate pass regularly, such as once a day.